On the train to work, a discovery scientist remembers that a program review is two days away and that a stack of papers is still unread. He wants something that he can open on his phone now and in a browser later.

Claude Chat fits this need. It is the chat interface available at Claude.ai, and it runs in the browser, on desktop and on mobile. Anthropic's Claude Science product guide lists it for quick queries, conversational drafting and day-to-day questions, with all staff as its primary users. One of the guide's examples is his case: a discovery scientist might use it to summarize a stack of papers ahead of a program review. Another has a medical writer pressure-testing a mechanism-of-action narrative, the account of how a drug produces its effect.